The on-call rotation for a fitness-coaching app is being redrawn, and the lead wants to know whose inbox gets the bad news when the company's Claude storage bucket has a problem.

With Enterprise Frontier Safeguards (EFS, in beta), Anthropic usually sends an email when a check of a customer-owned bucket fails. That includes a **Draining** bucket, one that a workspace used before and none uses now. The recipient depends on the platform:

- Ordinarily, the email goes to the organization members who can manage encryption keys.
- On Claude Models on Google Cloud (Anthropic managed) and on Claude Platform on AWS, it usually goes instead to the person who completed the organization's setup.

The lead should identify those people and have them forward such messages to whoever is on call. The email is usual, not guaranteed, so the rotation shouldn't depend on it alone.